An agency spins up a fresh environment for every client chatbot. The lead developer would like a single `terraform apply` to create a new Claude workspace and fill it with that client's agents.

The Anthropic Terraform provider can't do both in one apply on the Claude API. It authenticates before it plans, and the credential determines the workspace where Managed Agents resources are managed.

The work splits into two configurations:

1. The first creates the workspace with `anthropic_workspace`, along with an `anthropic_federation_rule` for it. A federation rule lets a workload, such as a GitHub Actions run, exchange its identity token for a short-lived access token that acts as a service account in the workspace.
2. The second runs with a credential for that new workspace and manages the Managed Agents resources.

In the second configuration, setting `workspace_id` in the provider block makes the provider stop if the credential acts elsewhere.